The requirements file of a beekeeping log assistant allows a wide range of releases for its Claude client, and the virtual environment was built months ago. Before planning an upgrade, the maintainer needs to know what is really running, which a range cannot tell him.

Asking the package directly settles it. With the project environment active, this prints the installed version of the `anthropic` Python SDK:

```bash
python -c "import anthropic; print(anthropic.__version__)"
```

That number is separate from the declared requirement, the `anthropic` entry in a manifest such as `pyproject.toml` or `requirements*.txt`. An upgrade from 0.x to 1.x begins by reading the declared one and, when an environment is available, the installed one. A project found to be on 1.x already skips the dependency bump and only cleans up call sites.